**Q: My dev laptop runs Windows. Can I still use Anthropic's `ant` CLI while I work with Claude Managed Agents? I signed in once and my script didn't seem to pick it up.**

You can install the `ant` CLI on Windows inside Windows Subsystem for Linux (WSL), using the same curl command as on macOS and Linux:

```bash
curl -fsSL https://platform.claude.com/install/ant.sh | sh
ant --version
```

As for the sign-in, check where your script runs. If you signed in with the CLI inside WSL, your code should run inside WSL as well so that it finds that sign-in. Claude Managed Agents and its self-hosted sandboxes, where the CLI can create sessions and read queue stats, are in beta.